A vendor-link approval from Anthropic covers two paths: Claude requests sent through the vendor's product, and requests that the company sends to Anthropic itself. No second approval is needed for the direct path. It does have its own setup, which follows the Finish setup steps on the main apply page for Enterprise Frontier Safeguards (EFS), a program that is in beta.